Four web frameworks, namely React, Angular, Vue.js and Vanilla JS (plain JavaScript), each have their own sample project for Zoom's ready-made video chat components. A developer working in any of these can find the matching repository listed in `partner-built/zoom-plugin/skills/video-sdk/references/ui-toolkit.md`. That file is the Video SDK UI Toolkit reference, part of the `video-sdk` skill in the Zoom plugin for Claude, which lives in anthropics/knowledge-work-plugins.